**My teammate and I were both changing storage settings on one Claude Workspace, and my call came back 409 `storage_changed_concurrently`. Did mine overwrite hers?**

It didn't. On the Claude API's beta Update Workspace endpoint (POST `/v1/organizations/workspaces/{workspace_id}`), `storage_changed_concurrently` means that another request changed the storage setting while yours was running. Your request therefore left that setting as it is. The code arrives with HTTP status 409 in `error.details.error_code`.

Recovery takes two steps. First read the Workspace, so that you see the storage setting as it now stands. Then send your request again if you still want the change. After reading, you may find that your teammate's value is the one you wanted, in which case nothing needs resending.